**`InputSchema` for C# tool runner tools**

`InputSchema` holds the JSON schema of a tool's parameters in the Claude C# SDK's tool runner, the beta helper that executes tools when Claude calls them. You write this schema by hand. `Properties` is a `Dictionary<string, JsonElement>` keyed by parameter name, with each value produced by `JsonSerializer.SerializeToElement`. `Required` lists the names of mandatory parameters.

```csharp
new InputSchema
{
    Properties = new Dictionary<string, JsonElement>
    {
        ["location"] = JsonSerializer.SerializeToElement(
            new { type = "string", description = "The city and state, e.g. San Francisco, CA" }
        ),
    },
    Required = ["location"],
}
```